**Q: Columns for metrics and ongoing work in the Operations plugin's `/status-report` template?**

The status-report skill in Anthropic's Operations plugin has a table for each. Key Metrics lists every KPI with its target, its actual value, a trend of up, down or flat, and a green, yellow or red status. In Progress tracks ongoing work by item, owner, status, ETA (the expected date) and notes for context. The template lays them out this way:

```markdown
### Key Metrics
| Metric | Target | Actual | Trend | Status |
|---|---|---|---|---|
| [KPI] | [Target] | [Actual] | [up/down/flat] | 🟢/🟡/🔴 |

### In Progress
| Item | Owner | Status | ETA | Notes |
|---|---|---|---|---|
| [Item] | [Person] | [Status] | [Date] | [Context] |
```